**Still getting `400` deleting a Claude API user profile even after archiving its workspace. Ideas?**

First confirm which workspace the request goes through. `DELETE /v1/user_profiles/{id}` has to be sent through a workspace that isn't archived, since archiving stops all requests through a workspace. Also confirm you archived every workspace whose `user_profile_id` holds that profile's ID, reading all pages of the workspace list. On Claude Platform on AWS, that means each AWS account and region you use.

If the `400` persists, read the error message and do what it says. It can give a time to wait before you retry, in which case send the delete again after that time.